Phase 2 of Anthropic's deck-refresh skill is titled "Read everything, find everything". In it, Claude is told to read every slide of the presentation and build a list. For each old value, the list records every location where the value appears, the exact text it appears as, and what it will become. The skill states that this list is the plan, and it is what Claude then shows to the user for approval before editing.